**`anthropic-ratelimit-tokens-limit` is showing a smaller number than our organization's limit. Bug?** *I thought this Claude API header always reflected the org.*

It doesn't always. The `anthropic-ratelimit-tokens-*` headers display values for the most restrictive limit currently in effect. If you have exceeded a workspace's per-minute token limit, for instance, they contain that workspace's values. When workspace limits do not apply, they return the total tokens remaining, with total defined as input tokens plus output tokens. The set has three members: `anthropic-ratelimit-tokens-limit` is the maximum tokens allowed within any rate limit period, `anthropic-ratelimit-tokens-remaining` is the tokens left, rounded to the nearest thousand, and `anthropic-ratelimit-tokens-reset` is the RFC 3339 time of full replenishment.